A wedding-photo service routes conversations to different Claude models, and each route needs to answer customers while an album export runs for minutes. The team asks whether this works on only one model family.

Async tools on the Messages API, where a slow custom tool call is answered with `status: "running"` and completed later, work on Claude Opus 4.8 and newer models across five families:

| Family | Models |
| --- | --- |
| Haiku | `claude-haiku-5-5` |
| Sonnet | `claude-sonnet-5`, `claude-sonnet-5-5`, `claude-sonnet-5-6` |
| Opus | `claude-opus-4-8`, `claude-opus-5`, `claude-opus-5-5`, `claude-opus-5-6` |
| Fable | `claude-fable-5`, `claude-fable-5-1`, `claude-fable-5-2` |
| Mythos | `claude-mythos-5`, `claude-mythos-5-1`, `claude-mythos-5-2` |

The feature needs no beta header of its own. A route that still points to an older model gets a 400 error once its request contains the wait tool, a running result, or a late result. For a model newer than these, the Models API on the Claude API reports support in `capabilities.async_tools.supported`.